An enablement specialist is onboarding new sellers and wants to see the rules that shape the emails, call scripts and LinkedIn messages Claude drafts for them, including how formal each should sound.

For the Common Room plugin, a partner-built plugin in Anthropic's knowledge-work-plugins GitHub repository, those rules live in a reference file of the compose-outreach skill: `references/outreach-formats-guide.md`. The file holds detailed format rules, examples and tone guidelines for each outreach channel. The skill tells Claude to follow it when writing all three formats from the strongest hooks. The skill's main file, `SKILL.md`, carries only a short version of the tone guidance: warm and conversational for inbound or community signals, more formal for cold or executive outreach. For the channel-by-channel rules and examples, the specialist opens the guide.